**Dropping the middle block of three**

A history holds thinking blocks A, B, and C from Claude Mythos 5.2, a model with preserved thinking. The next request sends A and C without B, or moves B somewhere else. A different request keeps all three blocks in order but fixes a typo in `system`, edits `tools`, or rewrites a message that came before them. The first request left out or moved a block between others, and the second changed content after Claude produced a block. On Claude Platform, both fail the prefix check.